How the credential reaches Claude depends on what makes the call. With the Claude SDK or the CLI, place your Developer API key in the environment as `ANTHROPIC_API_KEY`, and the tool picks it up. When you build the HTTP request yourself, you supply the key in a header:

```http
POST /v1/messages
Authorization: Bearer YOUR_API_KEY
anthropic-version: 2026-10-21
content-type: application/json
```

The line that authenticates here is `Authorization`, with the key following the word `Bearer`.